Setting `ANTHROPIC_WEBHOOK_SIGNING_KEY` in the environment supplies the `whsec_`-prefixed signing secret to `client.beta.webhooks.unwrap()`, the beta SDK method that verifies Claude Managed Agents webhooks. Because the secret comes from the environment, a Python client constructed with no arguments picks it up:

```python
import anthropic

client = anthropic.Anthropic()  # reads ANTHROPIC_WEBHOOK_SIGNING_KEY from env
```